# Decision Guide: Does Your Claude Traffic Need User Profiles?

A user profile is an opaque ID that a business building on Claude assigns to one end customer and sends with each request made for that customer. The situations below show when the feature applies.

**Only your own company uses Claude.** User profiles are unnecessary. They were designed for platforms that offer Claude in a product or service to people outside the company.

**You offer a Claude-based product or service to outsiders.** Your platform is the intended audience. User profiles are required in some cases, including when Anthropic has told you to use them.

**You serve outside customers, and your staff use Claude too.** Give profiles to the end customers only. Employees should not receive profiles, since your own usage doesn't need one.

**You operate a gateway or resell API access.** The feature applies to you as well. Each company that buys API access from you gets its own profile, with the profile's `access_type` set to `passthrough`.

**You reach Claude through a cloud provider.** User profiles work on AWS, Google Cloud and Microsoft Foundry. Setup and support vary by platform and by model, so an arrangement that works on one provider or with one model may differ on another. In some cases you must link your cloud account to your Claude organization. Read Anthropic's guidance on using user profiles on a cloud platform before you create the first profile.